**Briefing: the Instacart plugin in the Claude marketplace**

Instacart has a listing among the plugins in the Claude marketplace. A plugin there is something a person adds to Claude, and the Instacart page carries an "Add to Claude" link for that purpose. The one-line description under the name reads "Groceries and more delivered as fast as 30 minutes." That sentence is the listing's own claim about delivery speed. The words "as fast as" give the quickest case rather than a time that holds for every order, and "and more" signals that the service is not described as limited to groceries.

*Stated uses.* The listing names three things a user can do with the plugin:

1. Find stores that are nearby.
2. Check whether a product is available.
3. Take meal ideas and recipes and turn them into groceries that are delivered.

*Tools.* Under its tools heading, the Instacart listing shows two entries, written exactly as follows:

- `cart`
- `search_products`

These two identifiers make up the whole tool list on the page. The three stated uses therefore sit alongside two named tools, and the listing gives the tool names without a separate description of either one. Anyone asked which tools the Instacart plugin provides for Claude can answer with those two names, spelled in lowercase, with an underscore joining the two words of `search_products`.